Priya administers accounts for a logistics company and wants to add a new analyst to a permissions group through version-controlled configuration. The Anthropic Terraform provider, installed from the source address `anthropics/anthropic` and currently in public beta, has a resource for this job: `anthropic_rbac_group_member`. It manages one User's membership in an RBAC Group.

The resource needs two required arguments, both Strings. `rbac_group_id` is the ID of the RBAC Group, and `user_id` is the ID of the User being placed in it.

```terraform
resource "anthropic_rbac_group_member" "example_rbac_group_member" {
  rbac_group_id = anthropic_rbac_group.example_rbac_group.id
  user_id       = "user_01WxYzAbCdEfGhJkMnPqRsTu"
}
```

Because the provider is beta pre-release software, Anthropic warns that breaking changes may require updates to her configuration as development continues.